**Calling Revoke API Key with curl**

Revoke API Key, a Claude API endpoint, can be called from curl as a POST with an empty body, marked by `Content-Length: 0`. The variable `$API_KEY_ID` holds the ID of the key being revoked, and `$ANTHROPIC_API_KEY` supplies the bearer token for the request. The command turns the key off for good, and this can't be undone.

```bash
curl https://api.anthropic.com/v1/organizations/api_keys/$API_KEY_ID/revoke \
    -X POST \
    -H 'Content-Length: 0' \
    -H 'anthropic-version: 2026-10-21' \
    -H "Authorization: Bearer $ANTHROPIC_API_KEY"
```